**Probe exited 1 right after I pasted in the model id. Could a typo really cause that?**

Yes, if the output reads `NOT WIRED`. That message with exit code 1 from `drop_block_probe.py --self-test` means the replay with an edited first message lost no thinking block, so Claude's preserved-thinking check never ran on it. A wrong model id is one known cause, since the check applies only to models with preserved thinking, such as Claude Fable 5.1 or Claude Haiku 5.5. Rule out the others as well:

- the platform doesn't have the controls
- the header is missing
- the field is misspelled
- a gateway or proxy drops the `anthropic-beta` header or the `block_binding` field

Hold off on measuring real conversations until the edited replay reports a drop.